# Design note: points of trust in a Claude Enterprise MCP tunnel

An MCP tunnel deployment for Claude Enterprise depends on four things that a team should account for: the software it runs, the proxy's certificate, the connect token, and the MCP servers behind the stack.

**Software.** Anthropic's release workflow signs the Helm chart and two images, `tunnel-gateway` and `tunnel-client`. The first image is the proxy. No signature check happens in Helm, Argo CD, or Docker, so verification belongs in the team's own procedure, ahead of every install and every upgrade.

**Certificate.** The proxy, `mcp-proxy`, needs a server certificate from a certificate authority (CA) trusted by the tunnel. The stack's setup component is able to create the CA and the certificate, and to add the CA with an Owner's setup token through the beta tunnel certificate API. That is the last of three options, and the rule is to pick the first that fits:

| Option | Fits when | CA key | Your work |
| --- | --- | --- | --- |
| Own server certificate | The CA key must stay out of the deployment | Outside the deployment | Create a dedicated CA, then issue and renew the certificate |
| Own CA | The deployment can't have a setup token or access to `api.anthropic.com` | In the deployment | Create the CA |
| Setup token | Neither row above fits | In the deployment | Ask the Owner for the token |

**Connect token.** Every request for the tunnel can go to any tunnel client that connects with this token. An Owner makes it under **Connect tokens > Create connect token**, giving it a name and an **Expires in** lifetime. It is displayed a single time, and its expiry needs to be recorded.

**MCP servers.** The servers must require OAuth. They also have to use Streamable HTTP and stay within the limits for MCP servers.